A support-ticket sorter runs on Claude Haiku 5.5. Its developer adds `fallbacks: "default"` so that declined tickets get answered elsewhere, yet they stay declined. He then names specific backup models in a `fallbacks` list, and the Claude API returns a 400 error.

Both results are expected. Claude Haiku 5.5 has no permitted fallback models, the set of models allowed to take over a refusal. It offers neither server-side fallback, where the API retries for you, nor fallback credit. The default setting therefore leaves a declined request declined, and an explicit list is rejected.

The working approach is his own retry, sent with no credit token, which can go to any model. He should budget for it: after a Claude Haiku 5.5 refusal, the retry pays the full price of writing the fallback model's cache.